# Timeline: one geography pin, from agent creation to refusal

This timeline follows a single `inference_geo` pin through Claude Managed Agents. The pin fixes which geography serves an agent's model requests, and the workspace setting `allowed_inference_geos` lists the values that pins may use.

**Step 1: the agent is saved.** A developer creates an agent with this `model` value:

```json
{"id": "claude-opus-5-6", "inference_geo": "us"}
```

The platform compares `"us"` with `allowed_inference_geos`. The value is on the list, so this first check passes.

**Step 2: a session is created.** The allowlist check runs a second time. Session creation is also the last chance to alter the pin for this session: a `model` override passed here can set the pin or clear it for this one session. The developer passes no override, and the session uses the agent's `"us"`.

**Step 3: turns are served.** From here on the session's pin cannot change. The check still repeats on every turn that the session serves, and it passes while `"us"` remains allowed.

**Step 4: the allowlist narrows.** Someone removes `"us"` from the workspace's `allowed_inference_geos`.

**Step 5: the next turn arrives.** The per-turn check now fails, and the running session refuses further turns. Its earlier successful turns earn it no exemption.

**Step 6: the application tries a fresh session.** New sessions cannot be created from this agent either, because the check at session creation rejects the same pin.

Steps 5 and 6 follow from a fixed rule: pins are never grandfathered when the allowlist narrows. Workspaces rely on these pins for compliance, so a pin that was valid when saved is judged against the current list each time.